A payments company creates a Slack channel for incident alerts. Before anyone talks to Claude there, the reliability lead attaches the channel to the team's on-call setup. A developer later notices that Claude never stops reading this channel, although his provisioning code chose no such behavior.

In Claude Tag, whose API is in beta for Claude Enterprise organizations only, the `reply_mode` setting controls how Claude takes part in a channel. A channel that stores none ordinarily gets `automatic`, under which Claude can stop reading a quiet or busy channel on its own. On-call channels are an exception. When a person attached the channel to an on-call setup before Claude's first use, it can start at `always_awake`, which acts like `automatic` except that Claude doesn't stop reading on its own.

The starting mode isn't final. The person who attached the channel, here the reliability lead, can pick another mode.